Managed Agents on Claude Platform uses one of two thinking modes, and the agent's model decides which. The general case is adaptive thinking: Claude determines whether and how much to think. Claude 4.5 models are the exception and run with extended thinking, where Claude thinks against a token budget. That budget is fixed, and the developer can't change it. Neither mode is selected by hand, since an agent has no `thinking` field.